**Our sister team's Anthropic organization already used this AWS account for EFS storage, and my test fails with "Another organization's External Storage". Do I need a brand-new AWS account?**

No, you can stay in that account. For Enterprise Frontier Safeguards (EFS, in beta) customer-owned storage on Amazon S3, start by verifying that what you deployed is the file the **Connect storage** dialog issued for this particular bucket, and run the test again. If **Test setup** fails once more, pick a new bucket name and give that bucket its own KMS key and roles. The same new-name fix applies when no other organization has ever used the account. If the replacement bucket hits the identical failure, tell your Anthropic account team.